Marisol is a backend engineer whose company serves its own customers through the Claude API and keeps a user profile for each of them. One customer needs to be sent somewhere to get verified, and Marisol wants her server to produce a link for that specific person.

The Claude API has a beta endpoint for this, called Create Action URL. It creates a link that sends the profile's end customer to the Verification Portal. The request is a POST, and the path carries the ID of the user profile:

```
POST /v1/user_profiles/{user_profile_id}/action_urls
```

Marisol replaces `{user_profile_id}` with the ID of the profile that represents her customer. Because the endpoint sits under one profile's path, the link it creates is for that profile's end customer, and its destination is the Verification Portal. The endpoint belongs to the beta user profiles part of the API.